**`.claude/skills` in a mounted GitHub repository**

`.claude/skills` is the directory in a mounted GitHub repository from which a Claude Managed Agents (beta) agent loads skills. An agent that has the `read` tool takes those skills in as agent instructions, and no review step comes first. Whoever can write to that directory can therefore supply instructions to the agent. Mount only repositories you trust, whichever other tools the agent holds.